**Questions and answers: housekeeping calls for Managed Agents in PHP**

Claude Managed Agents applications accumulate environments, sessions and session resources (items such as files attached to a session). These answers use the Claude PHP SDK, where the calls are under `$client->beta`.

*How do I see which environments exist?* Use `$client->beta->environments->list()`, which needs no arguments. When the ID is already known, `$client->beta->environments->retrieve($environment->id)` returns that one environment.

*Why can I not delete an environment?* Deletion through `$client->beta->environments->delete($environment->id)` is allowed only for an environment that no session references.

*What can I do with an environment that sessions still use?* Archive it with `$client->beta->environments->archive($environment->id)`. Afterward it is read-only, and the sessions already created in it continue.

*How do I see what is attached to a session?* Call `$client->beta->sessions->resources->list($session->id)` and iterate over `data`. Check `type` before reading `id`, because `memory_store` entries lack one.

*Do the removal calls take the same arguments?* The environment calls take just the environment ID, and deleting a session takes just the session ID. Detaching a resource takes two values, the resource ID followed by a named `sessionID`.

```php
// Environment: one ID
$client->beta->environments->archive($environment->id);

// Resource: resource ID plus the session it belongs to
$client->beta->sessions->resources->delete($resource->id, sessionID: $session->id);

// Session: one ID
$client->beta->sessions->delete($session->id);
```

The three calls act on different objects. The first retires an environment while leaving its sessions running, the second detaches one resource from a session, and the third deletes the session itself.